**Test permissions for the local Microsoft 365 connector**

**Test permissions** is an option in the in-app configuration window of Claude Desktop on 3P, available for the local Microsoft 365 connector in version 20.3155.0 or later. The admin selects it and signs in to Microsoft. The result lists every permission that isn't approved yet, together with the tools that can't work without it. From Claude Desktop 20.10192.0, the test also runs on a device whose connector entry comes from the Enterprise Admin Console or from device management.